A photo-printing company serves its MCP server from one domain, keeps images on a second domain it owns, and generates download names under `downloads.example.com`. Farah, the developer, wants to know what proof to prepare so that Claude can exchange images with these places.

For file transfers with a Claude connector, Anthropic approves a file host when it can confirm that the developer controls it. The proof depends on the host:

* **The MCP server's domain**: the request is enough.
* **Another domain of hers**: her own website or documentation shows that the domain is hers.
* **A wildcard**, such as `*.downloads.example.com`: the domain is hers, and she controls every name under it.

If Farah also serves files from `downloads.example.com` itself, she adds that host separately from the wildcard.